Before a client demo, Priya wants to check a stored sign-in that her agent uses for an outside tool server. So far her habit has been to start the whole agent and watch what happens.

The Anthropic Python SDK has a dedicated beta validation call on credentials, which are nested under vaults. Its name, `mcp_oauth_validate`, refers to MCP, the open standard, and to OAuth:

```python
validation = client.beta.vaults.credentials.mcp_oauth_validate(
    credential_id,
    vault_id=vault_id,
)
```

The method sends POST /v1/vaults/{vault_id}/credentials/{credential_id}/mcp_oauth_validate. Its signature is `(credential_id, *, vault_id)`, so it takes only the two IDs, and `vault_id` must be given by keyword. The result is a `BetaManagedAgentsCredentialValidation`, which is a different type from the `BetaManagedAgentsCredential` that `retrieve` returns for the same credential.